A freelance illustrator has several client projects that he made on Anthropic's old design website, and he wants to keep them now that the site is gone. Anthropic closed that site, claude.ai/design, on December 14, 2026, when Claude Design became part of Claude itself. The Claude changelog entry from that date warns that projects remaining from the site will be deleted, and it says that the Help Center covers how to move or download them before that happens. The illustrator should follow the Help Center instructions and either move or download each project he needs. Only the projects can be kept this way: chats and comments from claude.ai/design do not move over.